Create-only fields (`system`, `tools`) and fixed fields (such as `model`) can't be altered inside a running Claude API message thread (beta). Changing one means starting a new thread. Send the full conversation again in a create request, marked `"thread": {"type": "create"}`, and put the new values on that request.